**Management quotes in earnings-preview-single**

The earnings-preview-single skill, part of the S&P Global plugin in Anthropic's financial-services repository, tells Claude to use 3-4 key management quotes from the company's most recent earnings call. The quotes are formatted as blockquotes and woven directly into the narrative of the HTML report, where they act as supporting evidence. Claude is told not to create a "Key Management Quotes" section heading for them.